Amara, a bootcamp graduate, opens `mcp_client.py` in the Claude Academy course "Claude with Amazon Bedrock" and cannot tell which code the project wrote and which comes from a library. Two things seem to talk to the tool-providing program, and she wonders whether one is redundant.

Both are needed in this design, because the MCP client has two parts. The Client Session is the actual connection to the MCP server, the separate program that offers tools, and it is part of the MCP Python SDK. The MCP Client is a custom class written for the project to make that session easier to use. The division shows in the class's methods, which hand the work to the session:

```python
async def list_tools(self) -> list[types.Tool]:
    result = await self.session().list_tools()
    return result.tools
```

Amara's application code uses the custom class, and the session carries out the communication.